**GitHub PAT about to expire, Claude Managed Agents session still running. Restart required?**

No restart is needed. A repository mounted as a `github_repository` resource in Claude Managed Agents can have its `authorization_token` (the GitHub Personal Access Token) rotated while the session runs. Call `client.beta.sessions.resources.update` with the resource's ID, the session ID and the new token. In TypeScript:

```ts
await client.beta.sessions.resources.update(resourceId, {
  session_id: session.id,
  authorization_token: newToken,
});
```

Here `resourceId` is the `id` of the mounted repository resource. It is returned at session creation, and `resources.list()` also returns it if you didn't save it. Changing which repositories are mounted is a different matter and does require a new session.